**House style rules for prompts that steer Claude's adaptive thinking**

Adaptive thinking means that Claude picks, per request, whether to reason and how far. These rules govern when prompt authors may add wording about it.

**Rule 1: Bring evidence.** By default Claude thinks as much as the request and the model's default effort call for. Leave that in place until your own tests show excess or shortfall. Relevant signs are lengthy reasoning on requests that need none, a quick and shallow reply to a request that called for care, and a conversation in which only certain turns are hard.

**Rule 2: Add wording only after effort.** Guidance belongs in the prompt when the chosen effort level still produces too little or too much thinking.

**Rule 3: Place it by scope.** System prompt text reaches every turn. Text at the end of a user message reaches one turn, and the cached prompt does not change.

**Rule 4: Start from these phrasings.**

| Goal | One turn (end of user message) |
| --- | --- |
| More thinking | `Please think hard before responding.` |
| Less thinking | `Answer directly without deliberating.` |

For more thinking on all turns:

```text
This task involves multistep reasoning. Think carefully before responding.
```

For less thinking on all turns:

```text
Thinking adds latency and should only be used when it will meaningfully improve answer quality, typically for problems that require multistep reasoning. When in doubt, respond directly.
```

**Rule 5: Treat Claude Sonnet 5.6 separately.** Asking this model for a direct answer can introduce errors in multistep calculations. To cut its thinking, begin the conversation with the system prompt text given in its prompting guide.